Certain jobs repeat on a calendar: reviewing code each morning, auditing dependencies once a week, or assembling a briefing from the tools you have connected. Rather than starting Claude by hand each time, a user of the Claude desktop app's Code tab can have it run automatically and recurrently. The Claude Code Desktop feature to set up for this is scheduled tasks.